# Troubleshooting your Claude Code habits: which Claude Academy course addresses what

Each entry pairs a common difficulty with the Claude Academy (academy.claude.com) course whose subject matches it.

**Difficulty: you have Claude Code but do not know how to put it to work on your project.**
Start with "Claude Code 101". It teaches using Claude Code on your codebase, with the aim that tasks which took an afternoon fit into one session. Expect 12 lessons, 1 quiz and 1.5 hours.

**Difficulty: you watch every step because you do not trust a long unattended run.**
"Claude Code in action" covers this. In 9 lessons and 1 quiz, lasting 1 hour, it teaches running long, hands-off Claude Code sessions you can trust, through four activities: steering, configuring, automating and verifying.

**Difficulty: you repeat your team's standards in every session.**
Skills are the way to teach Claude Code your standards once so that it applies them consistently. The course on this is "Introduction to agent skills", which has 6 lessons, takes 1 hour and lists no quiz.

**Difficulty: you are unsure what to expect from a language model at all.**
This is a gap in your mental model rather than in your Claude Code setup. "AI capabilities and limitations" explains what large language models can and cannot do, working through next-token prediction, knowledge, working memory, steerability and context limits. It is the longest of the four, at 3.5 hours for 13 lessons and 1 quiz.

Taking all four courses comes to 7 hours, half of it on the three courses about Claude Code and half on the general one.